**Code review: a Go cleanup job for old EFS keys and buckets**

A pull request proposes a nightly Go job for a team that runs Enterprise Frontier Safeguards (EFS, in beta) on Google Cloud's Agent Platform. The job deletes any Cloud Storage bucket and disables any Cloud KMS key that the project's EFS settings no longer name. The reviewer left three comments.

*Comment 1: the deletion rule is unsafe.* A key or bucket that has dropped out of the active settings is still in use. After you replace, remove or turn off a key or bucket setting, Anthropic still needs that resource for the data already stored. It must keep working in Google Cloud, and the access that you granted must stay in place, so the job shouldn't revoke permissions either.

*Comment 2: take the date from the data controls.* Have the job retrieve the project's data controls and look for the resource among the retired keys or retired buckets. Each stays until the expiry time listed there. A resource appears in those lists only after EFS stops using it for new data, so absence from the lists is no permission to delete it.

*Comment 3: use the Go names and the right service.* The draft reads snake_case fields, but the Go SDK spells them differently:

| Base name | Go and C# | Java and PHP |
|---|---|---|
| `retired_keys` | `RetiredKeys` | `retiredKeys` |
| `retired_buckets` | `RetiredBuckets` | `retiredBuckets` |
| `expires_at` | `ExpiresAt` | `expiresAt` |

The description also says the job will "ask Agent Platform" for these settings. The data controls API, which is in beta and which sets a project's Cloud Storage buckets and optional Cloud KMS keys, is called on the Claude API. Point the client there.